**Slack connector (Claude marketplace)**

The Slack connector is an integration listed in the Claude marketplace on claude.com under the name "Slack". It links Claude to Slack, and its listing sums up what Claude can then do in one line: "Send messages, create canvases, and fetch Slack data". Two of those abilities put content into Slack, namely messages and canvases, while the third brings Slack data back to Claude.